**Q: I'm new to quality work. How does the nonconformance write-up skill in Claude for Manufacturing decide whether a problem covers one part, one run or more than that?**

The `ncr-writeup` skill in Anthropic's Claude for Manufacturing plugin reasons outward from the suspected cause, working through what that mechanism could touch. The result is the suspect scope, the set of parts that might be affected. Three of its cases show the range:

- One setup with no intervening tool change makes the whole run on that setup suspect.
- One material lot makes every part made from that lot suspect, which may span several work orders and several weeks.
- A genuinely one-off event, such as a dropped part or a single mis-load, affects only that part.